A film festival's schedule assistant keeps a side table that maps each screening note to its name and address, only so that a caption can be printed under answers. The table drifts out of date whenever the program changes.

It can be deleted. When notes reach Claude as `search_result` blocks in the Messages API with citations enabled, each `search_result_location` citation repeats the `source` and `title` that the app supplied. The caption can be built from the citation alone.

The two fields differ in type. In a citation, `source` is always a string, but `title` is a string or null, even though a title is required on the block you send. Python code reading the citation as a dict should fall back accordingly:

```python
label = citation["title"] or citation["source"]
```

`source` may be a URL or any stable identifier, such as `kb://article-1234`.